Rate limit usage on the Claude API goes up with every request that ends in a classifier refusal. A classifier refusal is the HTTP 200 response, marked `stop_reason: "refusal"`, that arrives when a safety check on the request or the response declines it. Billing is a separate question: some refusals are charged and others aren't, but both kinds count against your rate limits. A refusal with empty `content` and zero output tokens has therefore still drawn on the limit.